**Publishing default on Claude Enterprise plans**

The Publishing setting for user-submitted skills and plugins has a conditional starting value on Claude Enterprise plans. If no setting has been chosen, it is "Open" for organizations with Skill and plugin security scanning on, and also for those that already had "Share with organization" turned on. All others start at "Requires review". An organization that already chose a setting keeps it. Selecting "Requires review" ensures every submission is reviewed.